An invoice-reconciliation agent produced an odd total, and its developer wants to see exactly what it passed to its tools and what came back. She is following the Claude Managed Agents session in her terminal, and new activity keeps arriving as she reads.

The terminal view of `ant beta:sessions connect` (ant CLI version 1.32.0 or later) has a detail toggle. Ctrl+O shows or hides tool inputs and results, token usage, and status events. To begin with detail already visible, she adds `--verbose` or its short form `-v`:

```bash
ant beta:sessions connect sesn_011CZkZAtmR3yMPDzynEDxu7 --verbose
```

Page Up and Page Down move through the transcript. Scrolling up pauses following, so she can study the earlier tool call at her own pace. Pressing End resumes following the live session.